An organization on Claude Platform on AWS whose sandbox code uses another organization's credentials has to move those Claude API calls out of the sandbox. So does one on Claude Models on Google Cloud (Anthropic managed), one that belongs to a K-12 school or district, and one with HIPAA readiness turned on. When the organization running a Claude Managed Agents (beta) session fits any of those descriptions, it can't use the trusted organizations list, the feature that would otherwise let those credentials work in its sandboxes.